**Q: I set `allowDangerouslySkipPermissions`, so nothing should ask permission. Why is my `canUseTool` callback firing for writes in plan mode? TypeScript Claude Agent SDK.**

Your assumption about the flag is out of date. Version 0.3.269 of the TypeScript Claude Agent SDK changed plan mode to route writes through `canUseTool`, the permission callback, even when `allowDangerouslySkipPermissions` is set.

From that version on, the flag does one thing: it enables switching to the `bypassPermissions` permission mode later. Setting it doesn't skip checks for writes while the session is in plan mode. Your callback therefore needs to handle those write requests. If you want permissions bypassed, the session has to actually switch to `bypassPermissions`, which is the move the flag allows.